Right after signing in to claude.ai from the import wizard and clicking **Fetch export**, a warehouse planner named Dele sees **Couldn't fetch your export** with a line below it: "The import can't start until a one-time download finishes". He suspects his claude.ai password or his account.

The message in Claude Desktop on third-party (3P) points to something else. Imports from claude.ai run through the Claude CLI binary, the helper program that also runs conversations. The wizard shows this message when two things are true: the computer has no version of the binary that can import a claude.ai export, and the download of one isn't finished. For people who sign in to fetch the export, as Dele did, it can appear as early as the **Fetch export** click. He waits a few minutes, then runs the import again.